**We haven't hooked up a SNOMED terminology server yet. I figure clinical-note-extract will just refuse to run until we do, is that the case?**

It will still run. The prerequisites for clinical-note-extract, a skill in Anthropic's experimental Claude for Healthcare plugin, are connectors for whatever code systems the extraction schema names. Its README lists ICD-10, HCPCS, NPI Registry, and a terminology server for SNOMED, RxNorm or LOINC.

Missing connectors don't block extraction. The fields that depend on the missing system stay `unvalidated`, and the completion report names which systems lacked a connector. With a schema that names SNOMED and no terminology server connected, the notes are extracted, those fields are left `unvalidated`, and the report identifies the gap.